To see how his translation agent's glossary notes changed over the weeks, Marcus has been copying them into dated text files by hand. He would prefer to read that history from his Rust program.

The Anthropic Rust SDK has a beta client for the versions kept in a memory store: `client.beta().memory_stores().memory_versions()`. Two of its methods read data. `list(MemoryVersionListParams)` calls `GET /v1/memory_stores/{memory_store_id}/memory_versions` and returns `Page<BetaManagedAgentsMemoryVersion>`. `retrieve(MemoryVersionRetrieveParams)` calls `GET /v1/memory_stores/{memory_store_id}/memory_versions/{memory_version_id}` and returns one `BetaManagedAgentsMemoryVersion`.

```rust
// list_params: MemoryVersionListParams
client.beta().memory_stores().memory_versions().list(list_params).await

// get_params: MemoryVersionRetrieveParams
client.beta().memory_stores().memory_versions().retrieve(get_params).await
```

The versions client hangs directly off `memory_stores()`, beside `memories()`, and its paths carry the store's ID but no memory ID.